An on-call engineer at a finance startup, Ruth, is setting up a dashboard that counts failures when her app's code execution calls go wrong. She wants one counter per kind of failure and needs the complete list of labels.

The list has four entries. `BetaCodeExecutionToolResultErrorCode` in the Claude beta Messages API is a string that takes one of these values: `"invalid_tool_input"`, `"unavailable"`, `"too_many_requests"` or `"execution_time_exceeded"`. All four are lowercase, and the multi-word ones use underscores.

Ruth starts her counters from those exact strings:

```python
error_counts = {
    "invalid_tool_input": 0,
    "unavailable": 0,
    "too_many_requests": 0,
    "execution_time_exceeded": 0,
}
```

Each time a code execution tool result reports an error code, her monitoring adds one to the counter with the matching key.